"Retrieval Augmented Generation" (RAG) is the fifth module of the Claude Academy course "Claude with Google Cloud's Vertex AI". Following an introduction, its lessons are Text chunking strategies, Text embeddings, The full RAG flow, Implementing the RAG flow, BM25 lexical search, A Multi-index RAG pipeline, Reranking results and Contextual retrieval. A quiz on Retrieval Augmented Generation completes it.